An energy utility's developer built a monitor for the company's Claude Enterprise plugin tooling. It detects trouble with the customer-managed encryption key, the key that the utility controls, by watching only for status `400`. During a key outage, a list call returned `503` and the monitor crashed on the unexpected status.

The Plugins API has more than one way to fail while that key is unavailable. Archive downloads, creates, version creates, and served-version changes return `400` with `cmek_key_disabled` or `cmek_key_network_blocked`, and deletes in the library marketplace can return `400 cmek_key_disabled`. Any of those requests can also return `503`. So can reads and lists, even though they normally succeed with the encrypted fields set to `null`.

The monitor needs a `503` path on every one of these calls, read-only ones included, alongside its checks for the two `400` codes.